# Postmortem: a summarizer that kept calling Claude Sonnet 4.5

This illustrative incident report concerns a nightly job that uses the Messages API on the Claude API.

**What happened.** In early December 2026 the job failed on every run with a 404 `not_found_error`. A sibling service that called the same model through Amazon Bedrock (`bedrock-runtime`) kept working.

**Background.** Anthropic told developers on September 30, 2026 that Claude Sonnet 4.5 would retire. An engineer responded with this edit:

```diff
- claude-sonnet-4-5-20250929
+ claude-sonnet-4-5
```

**Root cause.** The shorter string is the same model's ID with the date removed. The notice covered both forms, so the edit bought no time, and both IDs stopped working at the November 30, 2026 retirement.

**Why the Bedrock service survived.** That retirement applied to Anthropic-operated platforms. Amazon Bedrock is run by a partner with its own schedule, and Claude Sonnet 4.5 remained available on `bedrock-runtime` as a deprecated model. Deprecated means functional but no longer recommended, and such models are likely to be less reliable than active ones.

**A detour during the fix.** The first patch proposed `claude-sonnet-5-5`, copied from an earlier cleanup. That ID is the recommended replacement for five older Sonnet models: `claude-sonnet-4-20250514`, `claude-3-7-sonnet-20250219`, `claude-3-5-sonnet-20240620`, `claude-3-5-sonnet-20241022` and `claude-3-sonnet-20240229`. It is an active model, so the move was permitted, but Anthropic's named replacement for Claude Sonnet 4.5 is `claude-sonnet-5-6`.

**Resolution.**

```diff
- claude-sonnet-4-5
+ claude-sonnet-5-6
```

The team applied the Claude Sonnet 5.6 migration guide, retested the job, and opened a ticket to migrate the Bedrock service.